Someone promoting Claude Code on an engineering team may need to decide which material to pass along, respond when teammates ask questions, and find ways to get more of the team using it. Guidance on these three matters (sharing, answering questions and growing adoption) is collected in one playbook for internal advocates, the Claude Code Champion kit.